**Q: So when a deal goes cold, crm-autopilot just flags it and I write the follow-up myself, correct?**

Not quite. For quiet deals, the crm-autopilot skill in Anthropic's small-business plugin tells Claude to draft the next touch as well, on the reasoning that a flag creates work and a draft removes it. Each draft is grounded in what happened last: the last exchange, what was promised, and what was left open. The skill's guide says a generic opener like "Following up on our conversation" converts poorly, and offers "You were going to check with Priya on the changeover timing — any word?" as a real message. Claude reads the shared voice profile so that drafts sound like the owner, and every draft waits for approval.